Kofi runs a nightly reporting agent for a retail chain on the TypeScript Agent SDK. Some nights it fails before doing any work, and his wrapper retries blindly until morning, whether the network blipped or the account lost access.

On Agent SDK v0.3.293 or later, two `startup_failure_reason` values on the result message tell these apart. `org_config_required_unavailable` means the session needs the organization's policies and managed settings before it can start and they couldn't be loaded, for example because of a network failure or an Anthropic server error. `org_config_refused` means Anthropic refused to provide them for this sign-in, for example because the sign-in expired or was revoked, or the organization doesn't allow Claude Code for this account.

Kofi sets `CLAUDE_CODE_STARTUP_FAILURE_RESULTS` to `1` in the `env` option so every reason arrives, and has the wrapper alert a person on `org_config_refused`.